A contractor named Tomás has inherited a shopping assistant that calls an inventory service, a cart service, and an order service. His client will not accept a single large rewrite, so he needs to bring the assistant in line with a reference design in small pieces.

The `/review-commerce-agent` command of the commerce-builder Claude Code plugin (repository anthropics/commerce-agents) sets a preparatory move for this. The command compares an existing agent with the reference in a conversion table and converts the rows the user picks. Before the first code row is converted, the agent's existing service calls become a subclass of `StorefrontBackend` or `MerchantBackend`. The stated reason is that this subclass lets the rows land one at a time. For Tomás, the order is fixed: his inventory, cart, and order calls move into the backend subclass first, and the code rows he chose follow individually.